An infrastructure assistant has Claude draft long deployment configs and hand them to a custom `save_config` tool. Engineers want to read each config while it is being written, yet it appears only after a long pause.

The Claude API feature for this is fine-grained tool streaming, which sends a tool's input to the client without server-side buffering. Its switch lives on each tool. Set `eager_input_streaming` to `true` on every user-defined tool whose input should stream this way, and enable streaming on the request too. In the Python SDK, with a supported model such as `claude-opus-5-6`, that means adding this key to the tool and calling `client.messages.stream(...)`:

```python
"eager_input_streaming": True,
```

The API does not validate input streamed this way. Partial or invalid JSON can reach the client, so the assistant should accumulate the fragments and guard the parse before saving anything.